**Q: My chatbot's history gets longer every turn, and I really don't want to keep shifting a cache marker by hand. Can the Claude API handle that for me?**

It can, with automatic caching. Add one `cache_control` field at the top level of your Messages API request, for example `cache_control={"type": "ephemeral"}` in the Python SDK. The system then puts the cache breakpoint, the point where the cached prefix ends, on the last cacheable block. Everything up to and including that block is cached, and later requests with the same prefix reuse it automatically. As the conversation grows, the breakpoint moves forward on its own. This mode of prompt caching is best for multi-turn conversations like yours, where the growing message history should be cached automatically.